**I planned to show the grader's thinking live in my dashboard using the "ongoing" events from a Managed Agents outcome. Which field has the reasoning text?**

None does. In Claude Managed Agents (beta), `span.outcome_evaluation_ongoing` is a heartbeat sent while the grader runs, and it carries `outcome_id`. The grader is the separate process, with its own context window, that scores each iteration against your rubric. Its reasoning is opaque: you can see that it is working, but not what it is thinking.

Use the heartbeat for a "grading in progress" indicator on the matching outcome. For text to display, wait for `span.outcome_evaluation_end`, which arrives when the grader finishes the iteration and includes a `result` and an `explanation`.